**Seven tools that begin with `describe_`**

Dimensions, metrics, projects, audiences, segments and calculated metrics each have a tool named for describing them: `describe_Dimension`, `describe_Metric`, `describe_Project`, `describe_Audience`, `describe_Segment` and `describe_Calculated_Metric`. A seventh tool, `describe_Cja`, completes the group. All seven belong to the Adobe Customer Journey Analytics plugin for Claude, whose marketplace listing shows them among 24 tools in total.